**Results the client receives and the result it must send**

Who supplies a tool's output in Claude Managed Agents depends on the kind of tool. For the built-in tools of `agent_toolset_20260401`, the client just reads the output from the session's events as `agent.tool_result`. For MCP tools it also just reads, this time `agent.mcp_tool_result`. Custom tools reverse the direction, because the application itself provides their output. It posts that output to the session as a `user.custom_tool_result` event.